**How to make a Claude widget and add it to an iPhone Home Screen**

Claude can build a personal Home Screen widget for information you want to check at a glance. These steps follow Anthropic's instructions from the December 14, 2026 beta launch.

**1. Check your device and update the app.** Widgets require iOS 26.4 or later (on Android, the requirement is Android 12 or later). Update the Claude app before you begin. Anthropic's Help Center has one article for iOS and another for Android.

**2. Ask Claude for the widget.** Say what you want to see and how it should look. One of Anthropic's example prompts reads:

> "Make me a Home Screen widget with my next meeting, what I need to know for it, and a button to join."

**3. Revise it.** If something should be different, ask Claude to change it. Move on once you are happy with the result.

**4. Place it on the Home Screen.**

1. Touch and hold the Home Screen.
2. Tap Edit > Add Widget > Claude.
3. Swipe to Widgets and tap Add Widget.
4. Tap Choose and pick your widget.

**5. Open the Claude app from time to time.** The widget keeps updating while the app is closed, usually refreshing every 15 to 60 minutes. After seven days without opening the Claude app, updates from Claude and from your connected app pause, and they stay paused until you open the app again.